**Comparing Scope Suffixes Across Zoom Calendar, Clips and Commerce**

The file `granular-scopes.md` belongs to the OAuth skill of the Zoom plugin (`partner-built/zoom-plugin`) in the knowledge-work-plugins repository that Anthropic hosts on GitHub. It takes its content from Zoom's developer docs, at developers.zoom.us/docs/integrations/oauth-scopes-granular/, and maps API endpoints to granular OAuth scopes for Zoom Calendar, Zoom Clips, Zoom Commerce and other products. A scope in it may appear with no suffix, with `:admin`, or with `:master`, and the forms listed vary by endpoint.

| Endpoint | Scopes listed | Forms |
|---|---|---|
| Get a calendar setting | `calendar:read:setting` | no suffix only |
| List all calendar settings | `calendar:read:list_settings` | no suffix only |
| Patch calendar settings | `calendar:update:setting`, `calendar:update:setting:admin` | no suffix, admin |
| List all clips | `clips:read:list_user_clips`, `clips:read:list_user_clips:admin`, `clips:read:list_user_clips:master` | all three |
| Transfer clips owner | `clips:write:transfer_owner:admin` | admin only |
| Transfer task status check | `clips:read:transfer_task_status:admin` | admin only |
| Commerce billing endpoints | `zoom_commerce:read:billing_documents:admin` | admin only |

The three settings endpoints act on the authenticated user's Zoom Calendar settings. The two that read have no `:admin` variant in the reference, while the one that patches has one.

Among Zoom Clips endpoints, listing all clips is alone in having a `:master` scope. The two transfer endpoints have no unsuffixed form at all.

The last row stands for three Zoom Commerce endpoints that share one scope: fetching the PDF for a billing document ID, fetching all billing documents for a distributor or reseller, and fetching the details of a specific invoice for a distributor or reseller.